**Q: Our reviewers want to trace each statement Claude makes to the original text. Isn't that just asking for a quote up front?**

Quoting up front is one technique, but the one that fits your reviewers is citing back to the document. The order differs. With quote-before-answering, the model pulls the supporting sentence first and answers from it. With citing back, the model answers first, then finds a quote that supports each claim and takes back any claim it can't support. A person can then check every claim that's left.

Claude Academy's Introduction to Evals course counts citing back among the three basic steps for reducing hallucinations, which are answers the document doesn't back up. The other two are quoting first and letting the model say "I don't know."